An IT administrator at a research boutique keeps a simple inventory of every add-on her colleagues use with Claude. A portfolio manager has asked for a financial data add-on, and she needs to record exactly which tools it exposes.

The add-on is Fiscal.ai, a connector on the Claude marketplace with the tagline "Clean Public Equity Fundamental Data". Its listing names two tools, so her inventory entry is short:

```
api_docs
execute_code
```

The Fiscal.ai connector for Claude provides `api_docs` and `execute_code`, and no other tool appears in the listing's tool list. Beside those two names she can note what the listing says the server supplies: fundamental metrics and ratios, company-specific KPIs (key performance indicators), revenue segments, adjusted metrics, and historical and current market quotes.